# What the sandboxed Bash tool in Claude Code covers

Claude Code includes a built-in, per-command sandbox called the sandboxed Bash tool. It relies on operating system primitives to limit the filesystem and network access of the commands Claude runs through three tools: Bash, PowerShell, and Monitor. You set it up from inside a session by running `/sandbox`, which opens the sandbox panel and lets you pick a mode.

Native Windows is not supported. A developer on a Windows host has two routes: run the Bash sandbox inside WSL2, or use a container or virtual machine instead.

The boundary is drawn around commands, and two groups of things in a session fall outside it.

The first group is the other built-in tools, such as Read, Edit, and WebFetch. These execute within the Claude Code process itself and do not spawn arbitrary code. Their control is permission rules written for a path or a domain, not the sandbox. If you want to limit which files Edit touches or which sites WebFetch reaches while using only the Bash sandbox, permission rules are the mechanism to use.

The second group is separate processes: MCP (Model Context Protocol) servers, command hooks, and plugin monitors. They run on the host with no constraint from the Bash sandbox. A hook or an MCP server is therefore not limited by the mode you choose in the `/sandbox` panel.

| Part of the session | What constrains it |
| :- | :- |
| Bash, PowerShell, Monitor commands | The sandboxed Bash tool |
| Read, Edit, WebFetch | Permission rules for path or domain |
| MCP servers, command hooks, plugin monitors | Not the Bash sandbox; they run unconstrained on the host |